**The risk that remains after code checks**

Even when a Claude API application allows only approved steps and values from its own lists, an attacker's text may sway Claude's choice among those options or the timing of a call. The code checks themselves hold firm. Three habits shrink the leftover exposure without eliminating it: distrusting all tool output, stating the origin of outside text, and escaping `<` and `>`. The cause of this remaining risk is prompt injection through tool output.